**I want a second test case from the Claude Cookbook's synthetic data notebook that isn't a near copy of the first. Should I clear everything and start over?**

Keep the first one and feed it back instead. The Python notebook "Generate synthetic test data for your prompt template" (model `claude-sonnet-5-5`) adds each generated test case, a dictionary of variable names and values called `extracted_variables`, to the example list and then calls its helper again:

```python
USER_EXAMPLES.append(extracted_variables)
result = get_test_data(prompt_template, USER_EXAMPLES, planning_text)
```

With a non-empty `USER_EXAMPLES`, Claude uses the example you already have when it makes the next one. The aim is an interestingly different test case, but that is a hope and not a guarantee, so read the new output and compare the two.